**Is there an API call that shows me every version of an eligibility list? And can any API key use it?**

The call is List Eligibility Lists, a beta endpoint of the Claude API at `GET /v1/user_profiles/eligibility_lists`. You pick the list with the `policy` query parameter, which holds the policy attestation key that names it, and the response returns that list's versions with the newest one first.

Access is restricted. Only platforms that Anthropic has approved for this can call the endpoint, so having an API key is not enough on its own. If your platform has that approval, the first item in the `data` array of the first page is the most recent version of the list.